**Relayed GitHub traffic**

Relayed GitHub traffic occurs in Claude Code sessions that use Anthropic-managed git behind a self-hosted Agent Proxy. It goes from the proxy to Anthropic, then on to GitHub. Each request is sent whole, with its headers, cookies, query string, and body; only the headers that the proxy removes are missing. GitHub's response reaches Anthropic as well.